A customer sends a fabrication shop a request for a new job, and the estimator has to find out what similar jobs really cost before naming a price. Claude for Manufacturing, Anthropic's plugin for manufacturers, includes a process for quoting a new job. The estimator can ask Claude to read the customer's request, list what's missing, compare costs on similar jobs and draft the quote for release. The cost comparison can rest on real records because the plugin has a connector, or link, to Oracle NetSuite. Through it, Claude pulls actual orders, inventory, production steps and job costs when it drafts a quote. The process stops at the draft. The plugin's skills are built to end with a user's review, so the estimator checks the quote and releases it.